**Worked example: two domains and one Claude Enterprise domain claim**

A company on Claude Enterprise owns `example.com` and `example.org`. Employees hold personal Claude accounts (Free, Pro, and Max) on both, and the admin wants to move them into the Enterprise workspace through domain claiming. The order of operations decides whether this takes one claim or two.

**Sequence A: the second domain is verified late.** The admin verifies `example.com` and initiates a claim. After the admin goes through the impact flow (a preview of affected accounts with CSV export, their identity provider status, and any warnings) and confirms, the `example.com` accounts get an email and an in-product banner immediately. Ten days later the admin verifies `example.org`. Its accounts receive nothing and don't migrate, because a claim covers only the domains that were verified when it was initiated. A second claim can't start yet either, since only one can be in progress at a time.

The admin waits for the first 30-day window to end, then reviews the `example.org` accounts. That view lists each personal account not yet in the organization, with its email address, plan type, creation date, and last active date, and exports to CSV for comparison against the identity provider (IdP). The admin then initiates a new claim, which has its own 30-day window and sends the same email and in-product notifications. The rollout spans two consecutive windows.

**Sequence B: both domains are verified first.** The admin verifies `example.com` and `example.org` before initiating anything. One claim and one deadline cover every account. This is the recommended order whenever it's possible, because each additional phase otherwise needs its own claim and must wait for the previous window to finish.